**Q: We already have a checkout that works. My understanding is that `/scaffold-commerce-agent` won't generate anything that takes payment or places orders. Have I got that right?**

A: You have. The command, from the commerce-builder plugin in anthropics/commerce-agents, generates no payment or order-placement code. Its `checkout` tool renders the cart for the host's own flow, the host being your application.

Several other things are fixed in the generated code. Fencing and provenance come with the imported executor and runtime and stay on; the commerce-trust-safety skill covers them. Skills are copied unchanged from the reference repo. The prompt, tools, and index are built once per process, with the cache rules described in the commerce-prompt-caching skill.